**`ANTHROPIC_API_KEY` in Claude Code**

`ANTHROPIC_API_KEY` holds an API key that Claude Code sends as the `X-Api-Key` header. When the variable is set, the key is used instead of a Claude Pro, Max, Ultra, Team, or Enterprise subscription, even if you are logged in. In non-interactive mode (`-p`), the key is always used when present. In interactive mode, Claude Code prompts you once to approve the key before it overrides the subscription. This command restores use of the subscription:

```bash
unset ANTHROPIC_API_KEY
```